# Glossary: server-side fallback terms for Claude message threads

Message threads are a beta feature of the Messages API (header `message-threads-2026-08-12`). A create request stores a conversation on the server, and each continue request adds only new messages. Server-side fallback, in which another model can answer in place of the requested one, is available with threads on the Claude API.

**`fallbacks`.** The parameter that turns on server-side fallback. A thread carries it on all of its requests or on none, so the create request settles the matter. The value itself is free to change from one request to the next.

**`thread_fingerprint_mismatch`.** The code of the 400 error returned when a continue request introduces `fallbacks` to a thread created without it, or omits it from a thread created with it.

**`fallback_message`.** An entry in `usage.iterations` showing that a fallback model wrote the response. Streaming clients find it in the final `message_delta` event. A thread keeps one model, so such a turn reaches you normally but is not stored, and its `id` can't be continued.

**Sticky routing.** Behavior that begins after a create request, or a request without `thread`, falls back. For about an hour, later create requests for that conversation that include `fallbacks` might go straight to the fallback model, with the requested model untried. The API stores none of those turns, and every answered one restarts the hour. Continue requests neither start nor use it. Organizations or workspaces with zero data retention or customer-managed encryption keys are exempt.

**Skipped model.** A fallback model for which the API can't rebuild the thread's conversation is passed over without an error. Claude Sonnet 5.5 might be skipped on a Claude Sonnet 5.6 thread, for example. When the requested model refuses and no fallback remains, the refusal is what you receive. Only the full conversation sent without a thread can fall back to a skipped model.